# Review notes on a draft summary of Claude Science data flows

A colleague drafted four statements about the Claude Science desktop app, the standalone app whose access ended on December 16, 2026 (January 8, 2027 for Enterprise) and whose saved work is added to Claude at claude.ai/move-claude-science. Each statement needs a correction.

> "Connector calls never touch Anthropic."

This merges two kinds of connector. Local connectors, both Featured and custom, call external services directly from the computer, and those calls bypass Anthropic. Connectors that Anthropic hosts, which come from the claude.ai connector directory, work differently: their calls go through Anthropic's connector service, the same as in claude.ai.

> "So results from a local connector stay off Anthropic's systems."

The outbound call is direct, but connector results are part of the conversation. The app sends Anthropic the conversation so far whenever Claude responds, and Anthropic retains those requests as model-call logs. Prompts, contents of files Claude has read (including PDFs), code and command output, images shown to Claude, and recalled memory facts are in there too.

> "Web search happens between the computer and a search engine."

Queries go to Anthropic first. Its web search service runs them through a third-party search provider, which is listed among Anthropic's subprocessors.

> "Custom skills live only on the member's computer."

Publishing changes that. Once a member publishes a custom skill, the app sends it to Anthropic, where it is stored alongside that member's claude.ai skills.

All of the traffic to Anthropic described above is sent over TLS and signed in with the member's Claude account.